A nightly backup job at a publishing house is supposed to save the newest build of an editorial plugin. The developer put `latest` in the download path and could not get the files that way. In the Plugins API (Claude Enterprise organizations only), the download endpoint `GET /v1/organizations/plugins/{plugin_id}/versions/{version}/content` needs an actual version ID and does not accept `latest`.

The fix is to find the ID first. Read the plugin and take `served_version_id` (the version members are served) or `latest_version_id` (the newest version). Alternatively, call `GET /v1/organizations/plugins/{plugin_id}/versions/latest`. In Python, with an Enterprise Admin API key holding the `read:plugins` scope:

```python
client = anthropic.Anthropic()
plugin_id = "plugin_01Hq3vX8kZcN2mB7pR4tY9wL"

version = client.organization.plugins.versions.retrieve(
    "latest",
    plugin_id=plugin_id,
)

with client.organization.plugins.versions.with_streaming_response.download(
    version.id,
    plugin_id=plugin_id,
) as response:
    response.stream_to_file(f"{plugin_id}_{version.id}.zip")
```